Client-side matching replaces the server's project filter when the Claude Compliance API rejects `project_ids[]` because a project is classic or has too many sessions. Call `GET /v1/compliance/apps/sessions/remote` without that parameter and keep the cloud-run sessions that belong to the wanted project. The result may be short, because listing without `project_ids[]` omits some sessions. The field to compare on each session is `claude_project_id`.